# Questions and Answers: Describing Your Work to the Corporate-Legal Plugin

These answers concern `/cold-start-interview`, the setup skill for the corporate-legal plugin in Anthropic's `anthropics/claude-for-legal` repository.

**Which company question does the skill rank highest?**
It calls the question of what the company does the single most important context. Its reason is that a SaaS vendor, a hardware distributor and a services firm have completely different playbooks.

**Do I have to type a description?**
No. You may paste a link to the company website, its "about" page, its Wikipedia article or its latest 10-K. The alternative is a single sentence stating what you sell, to whom, and whether through direct sales, channel, marketplace or subscription.

**What does the escalation question in Part 1 want?**
It asks who receives a matter that needs more senior sign-off. Examples include a novel issue in diligence, a materiality threshold decision and a consent matter with director conflicts. Give a name, give a role such as the GC, your partner or the deal lead, or say "I decide myself."

**Where does that answer go?**
It supplies the escalation routing for /diligence-issue-extraction, /material-contract-schedule, /written-consent and every other skill in the plugin, letting the plugin choose between "you can handle this" and "loop in [X]."

**My practice is maritime law and matches none of the practice settings. What happens?**
Maritime is among the skill's examples of practices outside its categories, alongside international arbitration, public international law, amicus-only, academic consulting, pro bono panel, tribal court and military justice. Claude is told to ask for a free-form description and to build the profile from it, marking which template fields were filled, adapted or left empty as inapplicable. The skill holds that a sparse profile resting on what's actually true beats one produced by a forced fit.